**Knowing whether a prompt works**

A freshly drafted prompt for Claude has unknown effectiveness, and it stays unknown until some objective method tests it. A personal impression of the prompt's quality is subjective judgment, not measurement. To get a measurement, you run the prompt against a set of sample inputs, score Claude's responses and use that score to guide changes. This systematic process is called a prompt evaluation workflow, and it is covered in the Claude Academy course on Claude with Amazon Bedrock.